**Refreshing groups from the identity provider**

A Claude Enterprise admin who wants to pull in identity provider groups manually can click "SCIM Sync," which sits beside "Add group" when SCIM directory sync is enabled. The groups that arrive this way, whether through that button or the automatic sync, are recognizable by a sync indicator in the list. Claude won't let an admin rename or delete them, and membership edits belong in the identity provider. An admin can still assign custom roles and spend limits to these SCIM groups, just as with groups built by hand.